**Changing a Slack channel's Claude Tag settings through the Claude API**

A Slack channel that has been set up for Claude Tag stores its own settings. The Claude API offers a beta endpoint, Update Slack Channel, for changing them:

```
POST /v1/organizations/claude_tag/slack_channels/{id}
```

The `{id}` segment names the channel. It is a string that begins with the prefix `slch_`. The request body carries a `settings` parameter of type `BetaClaudeTagSettingsUpdate`, and that object holds the settings to change.

Three cases decide what happens to any given setting, because the update is partial. A setting sent with a value is changed to that value. A setting left out of the request keeps whatever the channel already stores. A setting sent as null is cleared, and the channel then inherits it. Omitting a setting and sending it as null are therefore different instructions: the first leaves the stored value alone, and the second removes it.

The update is also all-or-nothing. When the endpoint refuses any one value in a request, it stores none of the settings in that request. Suppose a call changes three settings and one of the values is refused. The two acceptable values are not saved either, and the channel's settings stay as they were before the call. The caller has to correct the refused value and send the changes again.